**Question:** I thought Claude Sonnet 3.5 was merely deprecated in late October 2025. So why would requests to it fail outright?

**Answer:** You're thinking of Claude Sonnet 3.7. Two announcements landed on October 28, 2025, and they were different steps. The Claude Sonnet 3.5 models were retired that day, and from then on all requests to them returned an error. Claude Sonnet 3.7 is the model whose deprecation was announced on that date. The deprecation notice for the Claude Sonnet 3.5 models had come earlier, on August 13, 2025. Failures on Claude Sonnet 3.5 after October 28, 2025 were therefore the expected result of retirement, and the fix is to move those requests to a model that hasn't been retired.